## `pause_turn` under the Python tool runner

`pause_turn` is the Claude API `stop_reason` given when a server-side tool hits its iteration limit and the turn has to be sent again to continue. From `anthropic` 1.1.0, the Python SDK's beta tool runner, `client.beta.messages.tool_runner(...)`, resumes such a turn by itself. The automatic resumption is tied to that version, so an application on an earlier release cannot count on it. A manual loop built on `client.messages.stream()` still appends the paused turn and re-sends.